`secret_name` and `secret_value` are the core of an environment-variable credential in a Claude Managed Agents vault (the credential store). They sit in an `auth` object whose `type` is `environment_variable`, next to `networking` (the hosts the secret can be substituted for) and the optional `injection_location` (the request parts that receive it). `display_name` sits outside `auth`.

```json
{
  "display_name": "Notion API key for sandbox",
  "auth": {
    "type": "environment_variable",
    "secret_name": "NOTION_API_KEY",
    "secret_value": "ntn_your-secret-here",
    "networking": {
      "type": "limited",
      "allowed_hosts": ["api.notion.com"]
    },
    "injection_location": { "header": true, "body": false }
  }
}
```

Self-hosted sandboxes don't support this credential type, because it requires Anthropic-managed egress.